Re-running a document review, or making incremental additions to it, does not require rebuilding the list of columns from scratch. In Anthropic's `corporate-legal` plugin, an existing schema file such as `.review-schema.yaml` can be passed to `/corporate-legal:tabular-review` with `--schema <path>`. A team that has no schema yet can begin from a prepared template stored in `references/` by using `--template <name>`; at present the one listed is `ma-diligence`:

```
/corporate-legal:tabular-review --template ma-diligence
```